A lawyer who finishes setting up the litigation-legal plugin from Anthropic's claude-for-legal repository is meant to leave knowing that no setup answer is locked in. The answers are stored in a practice profile, a plain text file that the user can open, read and edit directly, at this path:

```
~/.claude/plugins/config/claude-for-legal/litigation-legal/CLAUDE.md
```

Giving the user that location, along with the assurance "Anything you answered can be changed," is the closing step that the plugin's `cold-start-interview` skill assigns to Claude.